**Q: We need to invite buyers to meet the company's executives. What goes in that invite if I use process-letter?**

A: Anthropic's process-letter skill, part of the Investment Banking plugin in anthropics/financial-services, calls this a management meeting invitation and gives it six parts. Logistics covers the date, time, location (or video link) and duration. Attendees names who from the company will present and who from the buyer should attend. The agenda and the ground rules come next. Materials says what will be distributed, namely the presentation deck and data room access. Follow-up describes the process for submitting additional questions after the meeting. This invitation is Step 4 of the skill's workflow for sell-side M&A processes.